**`client.beta.messages.tool_runner`: Python pattern for a browser plus a desktop**

`client.beta.messages.tool_runner` runs Claude's beta browser and computer toolsets together when both instances are in `tools`. In this Python SDK code, `MyBrowser` and `MyDesktop` are your own driver classes. `backend`, `display`, `url_policy` (checks `navigate` URLs) and `confirm` (approves or refuses calls) are also yours. One `with` statement opens both instances.

```python
with (
    MyBrowser(backend, url_policy=url_policy) as browser,
    MyDesktop(display, confirm=confirm) as desktop,
):
    runner = client.beta.messages.tool_runner(
        model="claude-opus-5-6",
        max_tokens=1024,
        tools=[browser, desktop],
        messages=[
            {
                "role": "user",
                "content": "Copy the heading on example.com into the open text editor.",
            }
        ],
        stream=True,
        run_tools_eagerly=True,
    )
    for stream in runner:
        print(stream.get_final_message())
```